**Fields of a `tool_use` block**

A `tool_use` block is the structured call that Claude returns for a client tool, one that your application runs, in the Claude API. It has four fields: `type`, `id`, `name`, and `input`.

```json
{
  "type": "tool_use",
  "id": "toolu_01A09q90qw90lq917835lq9",
  "name": "get_weather",
  "input": { "location": "New York, NY", "unit": "fahrenheit" }
}
```

The `input` object holds the arguments, and they might not come from the user. A prompt of only "What's the weather?" can produce the block above, particularly with Claude Sonnet models such as Claude Sonnet 5.6.